**What's a port supposed to do when the original code is itself buggy? Asking about the policy proposed in the code-migration-kit's toml run.**

Reproduce the bug and mark it. The run1-toml difference report in Anthropic's code-migration-kit-with-claude-code repository reviewed TypeScript ports of toml 0.10.2's Python encoder, and its Amendment 1 proposed an addition to rulebook section S0, the section that sets the "translating, not improving" posture. When the original's behavior is defective, meaning malformed output or a crash, the port would reproduce it bug-for-bug and mark the site with:

```
BUG(port): <repro>
```

This would be a third greppable marker alongside TODO and PERF. Parity scenarios, the behavioral comparisons against the original, would assert the defective output. Fixes would ship only in a flagged post-parity patch.